More than three comparable numbers in one paragraph is the threshold at which figures leave the prose of a trial forecast report and go into a table, new or existing, so that the text can carry the argument. Beneath each table the reader should then find a brief paragraph on what its rows contribute and why they carry their weight. Anthropic's Clinical Trial Forecast skill gives Claude both instructions in its copy-editing prompt, the file `copyedit_section.md` in the anthropics/life-sciences repository.